A Claude Home Screen widget is a personal widget that Claude makes on request in the Claude app for iPhone, iPad, or Android. Creating one takes two steps. The user first updates the Claude app, and then asks Claude in a chat to make a widget for the Home Screen. The Claude changelog described this process on December 14, 2026, when the feature was in beta on Pro, Max, and Ultra plans.